**Organization policy messages for Claude Code Remote Control**

`Remote Control is disabled by your organization's policy` and `Remote Control was turned off by your organization's policy` both mean that an organization's policy blocks Remote Control in Claude Code. `Your organization requires Trusted Devices for Remote Control, but this device is not enrolled` means that the organization demands Trusted Devices and the current device lacks enrollment. `Trusted devices now required — run /remote-control to start a new session` names its own next step:

```
/remote-control
```